Automatic escalation triggers, as defined by the escalation-flagger skill in Anthropic's commercial-legal plugin (anthropics/claude-for-legal), are items that go up for approval regardless of the contract's dollar value. They sit alongside the team's escalation matrix of approvers and thresholds. The skill names three typical triggers: unlimited liability, IP assignment, and anything on the playbook's "never accept" lists.